The Hunter plugin for Claude does more than look up email addresses and contact data. According to its listing in the Claude marketplace, Hunter also organizes leads (prospective contacts) and lists, runs outreach sequences (series of outreach messages), and pushes to the user's CRM, or customer relationship management system. The listing says that all of these functions happen directly in Claude.